**Q: One of our runner VMs died while a Claude Code session was in the middle of a shell command. When the session comes back on another machine, will that command be skipped or run a second time?**

It can run a second time. In a Claude Code self-hosted environment (public beta on Team and Enterprise plans), cloud sessions execute on runners that you deploy inside your own network. If a runner is lost partway through a command, the session can resume on another runner. There, Claude sees the interrupted tool call paired with a result stating that its outcome is unknown. Because the result confirms neither success nor failure, the cut-off command may be executed again. This is a known limitation of the current release, so don't assume that an interrupted command will be skipped.